**Four Use Cases for Web Search on the Anthropic API, Compared**

When Anthropic launched its API web search tool on May 7, 2025, for Claude 3.7 Sonnet, the upgraded Claude 3.5 Sonnet, and Claude 3.5 Haiku, it listed four use cases that benefit from real-time data and specialized knowledge. They differ in what gets built and in which kinds of current information are involved.

| Use case | What Anthropic described | Information involved |
|---|---|---|
| Financial services | AI agents that perform analysis | Real-time stock prices, market trends, regulatory updates |
| Legal research | Tools that access recent legal material | Recent court decisions, regulatory changes, legal news |
| Developer tools | Claude referencing technical material | The latest API documentation, GitHub releases, technology updates |
| Productivity | Agents that incorporate business information | The latest company reports, competitive intelligence, or industry research |

Two of the four overlap on regulation. The financial services case mentions regulatory updates, and the legal research case mentions regulatory changes.

The developer tools case has a close parallel in one of Anthropic's own products. The same announcement said web search was available in Claude Code, where enabling it gave access to current API documentation, technical articles, and other information on development tools and libraries. Anthropic called that access particularly valuable when a developer is troubleshooting obscure errors, implementing features that need version-specific API references, or working with frameworks that are new or rapidly evolving.